"Everything" is how an esports league's staff handbook generator describes any Claude role with a broad grant. An editor asks whether "everything" covers beta features, models and the admin panel.

Claude Enterprise custom roles can hold two blanket grants, each an `action` on a permission whose resource type is `organization`:

- `capability_access_all` grants every product feature.
- `capability_access_all_ga` grants every stable product feature, meaning every feature not labeled beta or research preview.

Three things fall outside both variants: model access, the admin-panel permissions whose names begin with `permission_`, and `inference_hooks_inspection`, which a role holds only through a row that names it.

The generator reads these actions from the Admin API's `GET /v1/organizations/rbac_roles/{rbac_role_id}/permissions` (scope `read:members`). It should word the two variants differently and state the three exclusions beside each.